A commercial lawyer who spends her week negotiating vendor contracts installs the product-legal plugin from Anthropic's claude-for-legal repository on GitHub and wonders whether it suits her work. The plugin's setup skill, cold-start-interview, addresses that in its opening lines. It says `product-legal` "is for people who review product launches, marketing claims, and feature risk — the legal side of shipping."

Her contract work falls outside those three areas, so the next words of the opening apply to her. Users whose field is different are pointed to another command:

```
/legal-builder-hub:related-skills-surfacer
```

A colleague who clears new features before release or checks advertising copy would be in the intended audience and could carry on with setup. The skill tells Claude to show this statement before asking any interview question, so a mismatch is visible at the start.